In `input_examples`, a Claude API tool definition carries example input objects that demonstrate to Claude how the tool is called. Support depends on the kind of tool. User-defined tools accept it, and so do client tools whose schema Anthropic defines, such as the memory, bash and text editor tools. Three client tools are excluded: the wait tool (`wait_20261101`), `computer_toolset_20260801` and `browser_toolset_20260801`. Server tools, which run on Anthropic's infrastructure, don't support the property.